If an access was never recorded, or an event described it inaccurately when committed, cryptographic verification of Access Transparency events on Claude Platform does not expose that. The proofs establish one thing, namely that committed content has stayed unchanged since Anthropic committed it. Access Transparency's coverage and the arrival time of its events are the same with or without them. These are the limits of the transparency log, the beta signed record served through the Compliance API.